# Code review: dispatching tool calls in an SMS chatbot

This function, written with the Anthropic Python SDK, comes from the Claude Cookbook "Tool choice" notebook (published May 15, 2024). `client` is an `Anthropic()` instance, `system_prompt` holds the instructions, and `tools` defines `send_text_to_user` and `get_customer_info`.

```python
MODEL_NAME = "claude-haiku-5-5"

def sms_chatbot(user_message):
    messages = [{"role": "user", "content": user_message}]
    response = client.messages.create(
        system=system_prompt,
        model=MODEL_NAME,
        max_tokens=4096,
        tools=tools,
        tool_choice={"type": "any"},
        messages=messages,
    )
    if response.stop_reason == "tool_use":
        last_content_block = response.content[-1]
        if last_content_block.type == "tool_use":
            tool_name = last_content_block.name
            tool_inputs = last_content_block.input
            if tool_name == "send_text_to_user":
                send_text_to_user(tool_inputs["text"])
            elif tool_name == "get_customer_info":
                print(get_customer_info(tool_inputs["username"]))
            else:
                print("Oh dear, that tool doesn't exist!")
    else:
        print("No tool was called. This shouldn't happen!")
```

**Tool choice.** The `any` type means that a tool call is mandatory and that the pick belongs to Claude. That explains two things here: the "shouldn't happen" message, and the need to branch on the tool name.

**Model.** `MODEL_NAME` and `tool_choice` are coupled. Claude Haiku 5.5 was selected because it allows forced `tool_choice`. A reviewer should flag a change to Claude Opus 5.5, Claude Sonnet 5.5, or Claude Fable 5.1, since each answers this request with a 400.

**Checks before dispatch.** The code tests the stop reason first and the block's `.type` second, and only then reads `.name` and `.input`. The type check is worth keeping: Claude Haiku 5.5 may return thinking blocks before the `tool_use` block, so blocks should be read by type rather than by position.

**Unknown names.** The inner `else` reports a tool name that has no matching function.

**Limit.** `response.content[-1]` selects a single block, so the function runs at most one tool call per response.